`UpdatedAt` is the timestamp on each agent version that the Go SDK returns when it lists the versions of a Claude Managed Agents agent (beta). It sits beside `Version`, the version's number. Both are read from the item that `iter.Current()` returns while looping over `client.Beta.Agents.Versions.ListAutoPaging`. The expression `version.UpdatedAt.Format(time.RFC3339)` turns the timestamp into a printable string.

```go
iter := client.Beta.Agents.Versions.ListAutoPaging(ctx, agent.ID, anthropic.BetaAgentVersionListParams{})
for iter.Next() {
    version := iter.Current()
    fmt.Printf("Version %d: %s\n", version.Version, version.UpdatedAt.Format(time.RFC3339))
}
if err := iter.Err(); err != nil {
    panic(err)
}
```